Setup work and per-customer work are distinct when a Claude Platform vendor has its customers apply to Anthropic for zero data retention (ZDR). Splitting traffic across workspaces and accepting the Platform Zero Data Retention terms are done a single time, followed by a check that access is on. That check doesn't license moving anyone's requests. Each customer then goes through its own sequence, which opens with a user profile and an enrollment link and ends with moving its traffic. These are steps 3–6 of the end-customer application path.